**How the asset-comps skill writes a competitive map**

The asset-comps skill, in Anthropic's GitHub repository anthropics/life-sciences, reaches Phase 3, Synthesis, when `current_phase == "synthesis"`. Its instructions are in `references/03-synthesis.md`. In this phase Claude turns research findings into a competitive map for the subject asset, the drug being studied. The map begins with what the landscape means for that asset and sets the main rivals against it. Everything after that is a reference document, dense with facts and meant to be read through.

The form follows from that purpose. Claude is told to write paragraphs under headings, on the reasoning that "A paragraph can say why one fact matters for the next. A stack of bullets can't." Prose without lists carries the bottom line, the standard of care, competitive dynamics and each competitor ranked at Level 1 or 2 (of the skill's four levels), apart from minor standard-of-care drugs. Tables hold what is compared across drugs: stage, efficacy, safety, dosing and timing. Every figure in a cell has its own source link.

Bullets are confined to the "Other programs" lists, Gaps and Sources. Each runs one or two sentences, and none is nested. A single drug's description must not be broken into labelled parts such as "Efficacy:", "Safety:" or "Limitations:", either as bullets or as one-line paragraphs.

The template's title line is:

```markdown
# [Asset Name] ([Company]): [Stage] [Mechanism] for [Indication]
```

Below it come Bottom line, Main rivals against the asset, Standard of Care Context, the category sections, Adjacent Mechanisms, Pipeline, Withdrawn/Failed, Competitive Dynamics, Gaps and Sources, in that order.